**Q: Claude Desktop on Windows says "Claude's SSH sign-in helper isn't working on this computer" and suggests reinstalling. I was about to uninstall it and start clean. That's safe, right?**

No, hold off. On Windows, don't uninstall or reset the Claude Desktop MSIX package, even if the card itself says to reinstall. Uninstalling or resetting can delete data that is kept in the package. The warning applies to admins and users alike, so an admin should tell the affected user not to do it either.

The safe route for this card, which means that the program showing the OpenSSH client's prompts is missing or broken, is to update Claude Desktop or deploy a newer version. If there's no newer version to move to, contact your Anthropic representative.